**Q: Most of us are on the main email domain, but one program team has addresses on a different one. Can they join our Claude organization too?**

They can, after one preparatory step. On Claude Team and Enterprise plans, Organization settings holds a list of allowed domains, meaning the email domains that are permitted to join your organization. Add the program team's domain to that list first, and only then bring them in. If you invite them by email under Organization settings > Members, remember that each pending invitation takes one of your purchased seats, so look at Total seats under Organization settings > Organization and access before you send.